**Untrusted directories and app photos in Claude Code**

In an untrusted directory, the `claude` command already showed a workspace trust prompt, and Claude Code 2.1.225 extended that prompt to `claude agents`. A second change in that version removed a step for images. A photo attached from the Claude app used to need a separate tool call to read it from disk; it now goes to Claude directly, as an improvement to Remote Control.